**Long debugging session, lots of screenshots, and now every message gets a 400 about being "unprocessable by the model." Is that a Claude Code message, and how do I get unstuck?**

The wording comes from the Claude API itself, which refused the request as one the model can't process. Claude Code displays it like this:

```text
API Error: 400 Request rejected as unprocessable by the model (too many or oversized images, or unsupported parameters)
```

When it keeps appearing in a conversation that holds images or documents, take them out yourself. Press Esc twice to step back past the turns where they were added, or run `/clear` to begin a fresh conversation.